Ten messages at a time, a dog-training chat service loops over its history and asks Claude to shorten each slice, then stitches the pieces together. The developer would like to delete that loop.

A single parameter covers the job. With on-demand compaction, in beta on the Claude API, the service sends the conversation as it currently stands and adds this field to the request body:

```json
"compaction": {"type": "summarize"}
```

The API summarizes every message in that request, one time, and answers with one `compaction` block holding the summary instead of a reply. The request also needs the `compact-2026-09-04` beta header, a model that supports the feature (such as `claude-opus-5-6`), and the same system prompt and tools as the rest of the conversation. The history must still fit in the model's context window when it is sent.